**Why a Claude reply can lack its opening words**

A reply that reads only `C` when the complete text should be `The answer is (C` is behaving normally if the request supplied `The answer is (` as its final `assistant` message. The Claude Messages API sends back just what Claude wrote after that point. The words you supplied are a prefill, accepted by non-retired Claude 4.5 and earlier models such as Claude Opus 4.5, and they never appear in the response content. To display or store the whole string, concatenate the prefill with the returned `text` value yourself.